A construction project manager asks a tightly specified question, naming a month, a particular team channel and several keywords, and very little comes back. Which restriction should be loosened first?

For initial queries that return too few results, the search-strategy skill in the enterprise-search plugin (anthropics/knowledge-work-plugins on GitHub) tells Claude to broaden them by removing constraints in a fixed order:

1. Date filters, so the search covers all time
2. Source or location filters
3. Less important keywords
4. Everything except the core entity or topic terms

In his case the month goes first, as a filter like `after:2025-01-01` would. A location filter such as `in:engineering` is removed next, followed by the secondary words. At the last step only the core entity or topic terms remain, so the subject of his question survives every stage.